# Decision Guide: How /explore-data Reaches Your Data

`/explore-data` is a skill in the data plugin of Anthropic's knowledge-work-plugins repository on GitHub. Given a table or an uploaded file, it builds a comprehensive profile showing the dataset's shape, quality and patterns ahead of any analysis. The command takes one argument:

```
/explore-data <table_name or file>
```

Its first step, accessing the data, depends on what is available.

**Is a data warehouse MCP server connected?** An MCP server here is the connection through which Claude queries a warehouse directly. In this case, pass a table name. The skill directs Claude to resolve that name, which includes handling schema prefixes and offering matches when the name is ambiguous. Claude is then to query the table's metadata (column names, types, and descriptions if they are available) and run profiling queries against the live data.

**Do you have a file instead?** The formats named are CSV, Excel, Parquet and JSON. Claude is told to read the file, load it into a working dataset, and infer the column types from the data itself.

**Is neither available?** The skill has Claude ask you either to supply a table name, with your warehouse connected, or to upload a file.

**Can you only describe the schema?** When you describe a table's schema, the instruction is for Claude to advise you on which profiling queries to run.

The two routes that have data differ in where column types come from: the warehouse route reads them from table metadata, while the file route infers them from the values.